**Q: We stake some assets and track them in TRES Finance. Is there one place to see the rewards and the staked positions?**

The `tres-report-advisor` skill in the TRES Finance plugin for Claude Code splits staking across two reports. For the individual reward transactions behind a rollup, which is an aggregated entry, it recommends Rollup Breakdown (`ROLLUP_BREAKDOWN`). That report only matters when the organization uses rollup rules; otherwise it is empty or identical to the Transaction Ledger. For current staking position balances, the skill recommends Asset Balances (`RAW_BALANCES`) filtered to Balance State = "Locked" or "Claimable".